Two questions help when planning an update to a Python client for Claude. Do you need a newer Claude API version? That takes a new major version of the library. Are you staying on the same major version? Incompatible changes are still possible if they are type-only, touch undocumented internals, or aren't expected to affect most users. This split between major and minor upgrades describes how the Anthropic Python SDK, the `anthropic` package, is versioned.